**The server card switch in MCP Inspector version 2**

In version 2 of the MCP Inspector, the switch on the server's card starts the Model Context Protocol (MCP) server and connects to it when the developer turns it on. It takes the place of the "Connect" button, which version 1 showed on the left side for the same job. The MCP Inspector is the Python MCP SDK's browser-based testing tool, and `mcp dev` now starts version 2.